The `legal-builder-hub` cold-start-interview skill, from anthropics/claude-for-legal, has Claude track any question the user skips. Before writing the profile and recommending a starter pack, Claude lists skipped or placeholder answers and asks whether the user wants to fill them now, then waits. The profile must never be written with silent gaps: each placeholder should be a deliberate skip the user confirmed. Skipped items can be filled in later with `--redo`.